**`computer_20251124`, `computer_toolset_20260801` and `browser_toolset_20260801`**

`computer_20251124` is a tool version for computer use, the capability that lets an agent operate a user interface, and Claude Sonnet 5 supports it. The same model also offers computer use through a toolset named `computer_toolset_20260801`, so either identifier is a valid route. A third identifier, `browser_toolset_20260801`, belongs to a different tool: the browser use tool, which Claude Sonnet 5 supports for tasks that happen inside webpages.